`chain_coverage.py` is the script that Anthropic's single-agent-loop-kit runs before a subagent is folded into the main agent. It is run for the subagent being folded and again for any subagent that shares a tool with it:

```bash
python3 <skill folder>/scripts/chain_coverage.py <traces file> .claude/hillclimb/<flow> baseline --exclude <router> --agent <name>
```

The script lists chains, and each chain on that list needs a baseline task that runs the whole chain and grades its end.